**Is there a way to get Claude to work with the texts on my Mac? I'd like it to read my messages and send some for me.**

Yes. The Claude marketplace on claude.com lists an extension called Read and Send iMessages, which lets Claude interact with the macOS iMessage app. Its listing describes it in one line: "Send, read, and manage messages through Apple's Messages app." Both things you asked about, reading and sending, are covered, and managing messages is included as well. The work happens through Apple's Messages app on macOS, using macOS automation features. Before the extension can access Messages or Contacts, you have to grant explicit permission through the macOS security prompts.